**Tracking whether a Managed Agents workflow run is executing or idle**

A workflow run in the beta Claude Managed Agents API can switch between executing and idle several times. A client should not assume that the executing state comes first, because a run may begin idle. Nor must a run resume before finishing: it can reach `workflow_run.status_ended` directly from idle. Each move to idle, for any reason, produces `workflow_run.status_idle`, while the initial start and each resumption produce `workflow_run.status_running`.